An admin who wants a Claude Tag setting to affect just one Slack channel, one workspace, or the entire organization can usually do so, because most admin settings apply at one of those three levels. Each level is called a scope. To find the page for a particular scope, open the Claude Tag admin page, go to **Claude's access**, and select the **Channels** tab.